**Get Token Issuer URL** is a field on the AWS console's IAM > Account settings page that appears after outbound web identity federation is enabled. Its value, shaped like `https://<uuid>.tokens.sts.global.api.aws`, is unique to the AWS account and gets registered with Anthropic for Claude API Workload Identity Federation (WIF). Python with boto3 can retrieve it as well:

```bash
python3 -c "import boto3; print(boto3.client('iam').get_outbound_web_identity_federation_info())"
```